The Clio plugin for Claude has Claude show the progress of Vincent, Clio's legal AI agent, and ask the user before Vincent takes a step needing approval. Its tool list includes five names that refer to live conversations, interruptions and approvals:

- `get_live_conversation`
- `get_live_conversation_event`
- `respond_to_interruption`
- `list_approval_keys`
- `stop_conversation`